**Will MCP let me write to Resources, or check a file's size without downloading it?**

That is planned work for the MCP Filesystems Working Group. Its charter lists create, update and delete as write operations to define for Resources. It also lists a metadata read, called `stat`, which would report three things about a single URI: whether it exists, its size, and when it was last modified. `stat` is meant to answer those questions without fetching the resource body. The group intends to define these operations in one or more Extensions Track SEPs, and the charter describes them as operations still to be defined.